The number of identity providers an enterprise has and the degree of data isolation it needs together determine an early decision in a Claude Cowork deployment. Depending on the answers, the enterprise sets up multiple parents, a parent-child arrangement, or a single org that uses groups and role-based access controls (RBAC). This decision is the org architecture. All the setup steps that follow are shaped by it, and changing it later is challenging.